Changing the role of an existing message means building a new object in PHP code for API version `2026-10-21` of the Claude API. Create an instance of the class for the role you want:

```php
$reply = AssistantMessageParam::with('Hello');
```

The method `withRole()` accepts the string only and answers a `Role` enum case with a `TypeError`. Arrays are more forgiving at run time: a `Role` case under the `'role'` key still works. PHPStan flags that usage now, however, and a string such as `'assistant'` is the form to write there.